Finding the correct path for a Zoom Video Management endpoint and learning how to orchestrate calls are handled in two different places in the Zoom plugin for Claude. Orchestration patterns belong to the rest-api skill's `../examples/` directory, which is not canonical for path names. Endpoint discovery belongs to the file whose methods and paths were generated from the official Zoom API Hub `paths` object, namely the reference `references/video-management.md`.